**A stop button that really stops**

Players in Mei's text adventure often press Stop halfway through a long scene. Her workaround sets a flag that hides any further text, while the request to Claude keeps running in the background.

The Anthropic TypeScript SDK gives her two ways to cancel a stream: `break` out of the `for await` loop that reads it, or call `stream.abort()`. A button handler sits outside the loop, so `.abort()` suits her. On a `MessageStream`, the object returned by `anthropic.messages.stream()`, `.abort()` is equivalent to `.controller.abort()`. It aborts the streaming request and also any in-flight network requests.

```ts
import Anthropic from '@anthropic-ai/sdk';

const anthropic = new Anthropic();

const stream = anthropic.messages.stream({
  model: 'claude-sonnet-5-6',
  max_tokens: 1024,
  messages: [{ role: 'user', content: 'Narrate the cave scene.' }],
});

function onStopPressed() {
  stream.abort();
}
```